`organization_id` is an optional query parameter of Get Plugin Version (`GET /v1/organizations/plugins/{plugin_id}/versions/{version}`), an endpoint of the Claude API's Plugins API for Claude Enterprise organizations. It serves a key with the `read:org_audit` or `read:compliance_org_data` scope that was created for all of a parent organization's linked organizations. With such a key, the parameter names a child organization of that parent to read instead of the organization the key was created in. The value is a string: the organization's UUID or its `org_`-prefixed ID.